A Windows build engineer keeps a small habit from months ago: before starting Claude Code background sessions, he deletes `~/.claude/daemon.lock`, because a leftover lock once blocked him completely. He wonders whether he still needs to.

On Claude Code v2.1.257 and later, a stale lock of that kind needs no help. When Claude Code can prove that the process which wrote `daemon.lock` is gone, it replaces the lock itself, and the background service that hosts background sessions starts normally. Before v2.1.257, such a lock blocked every start until the file was removed by hand, which explains his habit.

One exception remains on Windows. If the lock names a process Claude Code can neither signal nor prove gone, every start fails with `nothing on stderr` and exit code 1, and deleting the file is still the fix.